Priya leads a platform team at a logistics company. She wants Claude Code to check with her engineers before it runs shell commands, and she wants a helper agent that reads files but never changes them. Her draft configuration uses phrases like "shell" and "file editing."

Claude Code identifies each built-in tool by an exact string, such as `Bash` for shell commands, `Edit` for targeted file edits, `Read` for reading files and `Agent` for spawning a subagent. Those same strings go into permission rules, subagent tool lists and hook matchers. Priya controls which tools Claude can use, and when it asks first, through permission rules in her settings, through hooks, or through a subagent's tool list. For her goals, she writes `Bash` in a permission rule, and she gives the helper's tool list `Read` while leaving out tools that change files, such as `Edit`.